Restricting events to only some users, finding the event that proves a user actually joined, and handling verification (CRC or event verification) are recurring topics among people building on the Zoom REST API. The partner-built Zoom plugin for Claude identifies these three as the common forum asks on one subject, and its rest-api skill files them under the "Webhooks" heading of the checklist "Forum-Derived Top Questions (REST API)".